Claude Code, Anthropic's command line tool for agentic coding, autonomously works through multi-step debugging workflows, according to the October 2025 article "Fix software bugs faster with Claude." It reads error traces, analyzes code across files, runs diagnostic tests and implements fixes while the developer focuses on other tasks. Anthropic contrasts this with traditional coding assistants, which wait for the next instruction. The article recommends Claude Code when bugs span an entire codebase.